A find-and-replace served a weather-data vendor well during setup: every `mcp-tunnel` in the team's notes became `mcp-tunnel-3`. Now a colleague is about to tear down the old connection between Claude and the forecast archive using those same edited notes.

Those commands would hit the wrong target. When a Claude Enterprise MCP tunnel marked "This is a beta tunnel" is replaced, `mcp-tunnel-3` is the name of the new install only. A removal command that names `mcp-tunnel-3`, or runs in its directory, acts on the new install.

For teardown, stop each install of the old tunnel under that install's own name, which is `mcp-tunnel` by default:

```bash
kubectl -n mcp-tunnel scale deployment/mcp-tunnel --replicas=0
```

The same care applies at the end, after the old tunnel is archived. Delete the old credentials with commands that don't name `mcp-tunnel-3`.